**Q: Beyond the app itself, which surrounding pieces (database layer, network gear) should I review before upgrading self-hosted Claude Managed Agents? We're on 0.16.0.**

Two areas come from the 0.17.0 and 0.16.0 changes.

On the database side, anyone upgrading from 0.17.0 or earlier who has a connection pooler or hand-written connection strings should check those strings. Some forms stop the migration, which is the upgrade's change to the database schema, or stop the server.

On the network side, anyone upgrading from 0.16.0 or earlier with a proxy, a firewall with path rules, or a model gateway should follow the steps for proxies, firewalls, and model gateways. Do that before you upgrade or change a proxy. Otherwise, requests can fail and sessions can lose files. Your release needs both checks, while a 0.17.0 deployment needs only the first of the two.